**Creating, reading, updating and deleting shared spaces in Zoom Team Chat**

An integration that lists, creates, fetches, reconfigures or deletes shared spaces uses five Zoom Team Chat API calls. Only the last three need a `{spaceId}`.

```
GET    /chat/spaces
POST   /chat/spaces
GET    /chat/spaces/{spaceId}
PATCH  /chat/spaces/{spaceId}
DELETE /chat/spaces/{spaceId}
```

The Zoom plugin's Team Chat reference names them in the same order: `listSharedSpaces` for the list, `createSpace` for creation, `getASharedSpace` for one space, `updateSharedSpaceSettings` for its settings and `deleteSpace` for deletion.